**I already ran `ant auth login` on my laptop. Will a PHP script using the Anthropic SDK pick that up, or do I still need a key in the code?**

It can use that login. Construct the client with no arguments and the Anthropic PHP SDK resolves credentials from the environment:

```php
use Anthropic\Client;

$client = new Client();
```

Three sources are supported: the `ANTHROPIC_API_KEY` variable, the `ANTHROPIC_AUTH_TOKEN` variable, or a profile created by the Anthropic CLI's `ant auth login`. This argument-free form is the preferred one for local development, Claude Managed Agents work included, and it keeps a hardcoded key out of your files. Reserve the `apiKey:` argument for cases where one specific key must be injected.